Lucia's machines for Claude Code cloud sessions start only when work arrives, and users say the first response feels slow. She has been subtracting log timestamps by hand to learn how long a new machine takes to become useful.

On-demand runners in a Claude Code self-hosted environment (public beta on Team and Enterprise plans) measure this themselves with Claude Code v2.1.330 or later. A runner is the process that executes sessions on her hosts. Both Prometheus series start the clock when Anthropic issues the runner's work order:

- `claude_code_self_hosted_runner_order_to_registered_seconds` stops when Anthropic accepts the runner's registration.
- `claude_code_self_hosted_runner_order_to_first_session_seconds` stops when Anthropic assigns the runner its first session.

Lucia plots the two together. She should expect gaps in the second one, which is absent on a standby runner that `--min-idle` starts.